**The console summarizes, the log explains**

On a self-hosted Claude Managed Agents server, risk detection runs checks that review agent sessions. The console page gives a short status for the latest check, while the details behind many of those statuses exist only in the server log. Search the log before you restart anything.

```
# Docker Compose
docker compose logs migrate cma-server

# Kubernetes
kubectl -n cma-server logs -l anthropic.com/role=server --tail=-1 --prefix
```

Three statuses show the division between page and log.

The first is "Last check couldn't start". The server's setup stopped the check, and the log gives the reason. One such setup is `inference.provider` set to `gateway`. A server that completed an earlier check displays **Failed** for the same problem, and the label's tooltip can say that the server's setup stopped the check.

The second is "Failed" or "Last check didn't finish". A shutdown during the check is one cause, so begin by clicking **Run check** or waiting for the next check. If the failure repeats, find `call failed` in the log, where the `status` value is your inference provider's answer. Then confirm that the server's inference credential can call `claude-haiku-5-5` and that you have met the provider's requirements.

The third is a count like **Last checked 6 of 9 sessions**. The page never says which sessions were skipped, but lines containing `call failed`, `no usable reply`, `session not reviewed`, and `session left out` name them. A session is left out when it is too large or the check reached a limit. A widening gap might mean that the server has lost access to the model.